**Q: Our company is writing its own MCP extension. I assumed we'd put `io.modelcontextprotocol` in front like the ones I've seen. Right?**

That prefix is the one official Model Context Protocol (MCP) extensions use. For a third-party extension, take a domain name that you own, reverse it, and use the result as the vendor prefix. This avoids collisions with other people's extensions and resembles Java package naming.

MCP extension identifiers have the form `{vendor-prefix}/{extension-name}`. A company that owns `example.com` would use `com.example/` as its prefix, giving an identifier like:

```
com.example/my-extension
```

Compare that with an official identifier such as `io.modelcontextprotocol/oauth-client-credentials`. Make sure the domain you reverse is one you actually own.